A systems analyst connecting crypto activity to the company ledger asks which accounts one mapping can control and how to refer to them. The tres-erp-rule-suggestions skill in the TRES Finance plugin for Claude Code lists seven account fields that a Tres Finance ERP rule can set: `inventory_account`, `income_account`, `expense_account`, `fee_account`, `gain_account`, `loss_account` and `unrealized_gain_loss_account`.

Assignments use a UUID, which is the value in parentheses after the account name in `chart_of_accounts.txt`. That file lists accounts in the form `"<name>" (<value>)`. The analyst copies the value into the rule's `accounts` object in `rules.json`:

```json
"accounts": {
  "inventory_account": "019cb750-28f8-72b7-8af0-8c9fba1d7555"
}
```

This example rule sets only one of the seven fields.